**A server known only by its numeric address**

Numeric addresses have no place in the lists that restrict an agent's web tools. Shortening one to `127.1`, wrapping it in brackets or switching from IPv4 to IPv6 changes nothing, because Claude Managed Agents wants the site's domain name for `web_search` and `web_fetch`. Requests under the `managed-agents-2026-04-01` beta header that include an address get an error that identifies the list and the item's position, counted from zero. For the first item of an allow list, it reads `allowed_domains.0: IP addresses are not supported; provide a plain hostname like "example.com"`.